# Troubleshooting secret references on the self-hosted Agent Proxy

A secret reference (`secret:<id>`) stands in for a credential's value on claude.ai, and the self-hosted Agent Proxy fills in the value from the matching entry of its secrets file.

**The credential is refused when saved.** Check the field. References are accepted for a bearer header value, a basic password, an OAuth 2.0 client credentials client secret or private key, an OAuth 2.0 JWT bearer private key, an AWS SigV4 secret access key, and a Google Cloud service account key with its additional header values. Anthropic rejects them elsewhere, and rejects forms like `file:<path>`. The form also declines OAuth 2.0 client credentials that combine a referenced client secret or private key with additional headers.

**OAuth 2.0 client credentials saved, yet each request is refused.** Look for a resource or additional parameters. Combined with a reference, they pass the form and then cause every request to be refused.

**A bearer request returns 401.** Review the stored value and its `Bearer ` prefix, then open the Claude Tag custom connector. For an entry named `example-api-token`, the header name should be `Authorization` and the **Secret reference** column should have received the id, which is saved as `secret:example-api-token`. The host, such as `api.example.com`, belongs in both **Allowed websites** and the entry's `allowed_hosts`.

**An `http://` request returns 403.** Saved credentials travel over TLS only. The proxy refuses a plain HTTP request that would carry one and sends nothing to the host. The port isn't restricted by `allowed_hosts`.

**A corrected entry has no effect.** The proxy must restart. On a VM, install the new file first. In Kubernetes, replace the ConfigMap, run `kubectl rollout restart` on the proxy's Deployment, and wait for the rollout.